**I work in Claude Code all day. Do I have to install anything for it to help me build on Claude Managed Agents?**

The skill you want, `/claude-api`, is provided by default in Claude Code. It gives Claude detailed, up-to-date reference material for building applications on Claude Managed Agents, and Anthropic highly recommends using it for best practices on setting up your application.

To set up a new Managed Agent from scratch, run this command:

```
/claude-api managed-agents-onboard
```

It starts an interview-driven walkthrough of the setup.